A `400` error reading `Workspace limit reached`, returned when creating a workspace on Claude Platform, means the organization already holds as many workspaces as it is allowed. Neither the default workspace nor any archived workspace contributed to that total. The account team handles requests for more. The ceiling behind the error is the default maximum of 1,000 workspaces for each organization.